Monitoring a Claude usage bill and wondering when a rate limit will kick in both come down to one unit of measurement, the token. Anyone who wants that unit defined, wants to predict the token count of a given text, or wants to see how tokens encode meaning can turn to the AI Fluency collection on Claude Academy. The relevant entry is "Tokens: why some inputs cost more than others".